The test prompts for a recipe-formatting skill have finished running, and the cookbook editor who requested the skill wants to see what came out and how it scored. A skill is a set of reusable instructions for Claude, and the `skill-creator` skill, in the skill-creator plugin of anthropics/claude-plugins-official, names a script for this moment:

```
eval-viewer/generate_review.py
```

Claude is told to use this script to show the user the results of the test runs, and also to let the user look at the quantitative metrics. This belongs to the evaluation stage of the skill-creation loop, where results are judged both qualitatively and quantitatively. The editor's feedback on what she sees is then what Claude rewrites the skill from, along with any glaring flaws apparent in the benchmarks.